Telling a user "A community MCP might exist, worth ten minutes of your time" skips a step, and leaving the user to choose between a community MCP (Tier 2) and an API wrapper (Tier 3) does not count as landing on a tier. Claude is expected to run the search itself, label any results as community and unverified, and settle on one of the two tiers with reasons in that same turn. If no search tool exists in the session, it reports the rung as not checked and explains why. Anthropic's Claude for Manufacturing plugin sets this out in its `custom-connector` skill.